`405 Method Not Allowed` is the status that a Model Context Protocol (MCP) server supporting only Streamable HTTP revision 2026-07-28 SHOULD return when an older client sends HTTP GET or DELETE to the MCP endpoint, the server's single POST path. Two legacy headers get quieter treatment. The server SHOULD ignore `Mcp-Session-Id` and neither mint nor echo session IDs. It SHOULD also ignore `Last-Event-ID`, since streams in this revision are not resumable.